Partway through a Claude Console form, an onboarding specialist at a retail-forecasting vendor wants to note which edition of Anthropic's qualifying-customer list a client appeared on. What she should do next depends on what exactly is absent from the screen.

The vendor offers Enterprise Frontier Safeguards (EFS), and the list is the EFS eligibility list. The control she is looking for is **Eligibility list version**.

If that whole control is missing, the Console can't record a list match. For a customer found on the list, she asks a developer to mark the customer as eligible with the API.

If the control is there but the version she matched against isn't offered under it, she first matches the customer against the newest eligibility list. The Console has no download for that list, so the newest version comes through the API or from the Anthropic account team.